# Supporting Resumable Messages in a client that has no SDK

A service that calls the Claude API over plain HTTP can use Resumable Messages, the beta feature that continues a long turn in a later request, provided it does two jobs that an SDK would otherwise ease.

The first job is switching the feature on. Put `resumption-2026-10-08` in the `anthropic-beta` header and `"resumption": {"type": "enabled"}` in the body. Both are needed. The opening request has no token, and later requests of the turn set `resumption.token`.

The second job is assembling the response. These requests should be streamed, as any long request is, so the service builds each message from stream events. When a block closes with `incomplete: true`, it stays out of `content`. SDK users get this result by reading the final message (`stream.get_final_message()` in Python), whose fields match a non-streaming response. That shape is the target, shown here in part:

```json
{
  "content": [{ "type": "thinking", "thinking": "", "signature": "EqQBCgIYAhIM..." }],
  "incomplete_content": [{ "type": "incomplete_text", "text": "An ind", "citations": null }],
  "stop_reason": "max_tokens",
  "stop_details": {
    "type": "max_tokens",
    "resumption": { "type": "available", "token": "Er0BCkYIBxgC..." }
  }
}
```

The `thinking` block finished, so it is in `content` and will be sent back. The token comes from `stop_details.resumption`. The `text` block was cut after "An ind", and its `incomplete_content` item is informational and never enters `messages`.

No concatenation code is required for that fragment. Once the `text` block completes, it is delivered in `content` as one block that includes its output from before and after the pause.